When a Team or Enterprise organization no longer wants any member using Claude's Microsoft 365 connector, it can take the connector away for everyone at once. Getting it back means adding the connector again and then checking the limits on its tools. The removal happens under **Organization settings > Connectors**: the menu in the **Microsoft 365** row holds an option worded like **Remove from your organization** or **Remove from your team**, followed by a confirmation.